Code Review admin settings gained an organization-wide option in the Claude Code 2.1.304 release on October 19, 2026. The option has Code Review review every repository in a GitHub organization, so the repositories do not have to be selected one by one. Its coverage includes repositories that are added to the GitHub organization later.